If Claude has stopped reading a very busy Slack channel without anyone changing its settings, that fits the Claude Tag reply mode `automatic` (**Respond automatically** in claude.ai), under which it can stop reading a busy or quiet channel by itself. To have Claude go on reading and replying when it can help, store this through the Claude Tag API (beta, Claude Enterprise organizations only):

```json
{"settings": {"reply_mode": {"type": "always_awake"}}}
```

That mode, `always_awake`, is called **Always awake** in claude.ai, and some channels might not offer it.